**Are `write` and `edit` in Claude Managed Agents two names for the same thing? And where does `bash` fit?**

They are three distinct built-in tools in `agent_toolset_20260401`, the prebuilt toolset of Claude Managed Agents.

- `write` writes a file to the local filesystem.
- `edit` performs string replacement in a file.
- `bash` executes bash commands in a shell session.

Picture an agent fixing a small script. Saving a brand-new helper file is a job for `write`. Swapping a misspelled variable name for the correct one inside a file is string replacement, which is what `edit` does. Running the script afterwards with a shell command is a job for `bash`. Each of the three can be enabled or disabled individually with `enabled: true/false`.